# Troubleshooting triggers on Claude Code cloud scheduled tasks

These entries cover the API and GitHub triggers of cloud scheduled tasks in Claude Code, formerly routines, which are in research preview.

**The POST returns `401`.** This is an authentication error. A task is fired by a POST to `https://api.anthropic.com/v1/claude_code/routines/<task ID>/fire` with that task's bearer token in the `Authorization` header. Check whether an example task ID or token is still in the request, and replace both with the URL and token copied when the API trigger was added.

**The run starts but does nothing with the `text` you sent.** The `text` field of the request arrives in a `<routine-fire-payload>` block, and the saved prompt must opt in to acting on it. Without an explicit reference, the task handles it as inert context. Add a line to the prompt such as "Investigate the alert described in the routine-fire-payload block".

**You ran `/web-setup`, yet GitHub events start nothing.** That CLI command only grants repository access for cloning. It does not install the Claude GitHub App, and it does not enable webhook delivery. A GitHub trigger needs the app on the subscribed repository no matter where the trigger was configured, and the web UI prompts for the installation when the app is absent.

**GitHub events worked earlier and then stopped.** Webhook events have hourly caps, both per task and per account. Events past the limit are dropped until the window resets.

**The task opens a new project thread on each run.** GitHub events can't start a task of this kind. Give it a schedule trigger or an API trigger.